After a local Model Context Protocol (MCP) server crashed and restarted, Oskar's note-taking tool went quiet. Ordinary calls worked again, but change alerts never came back.

SEP-2575, the Final MCP proposal created 2025-06-18, explains the symptom. Those alerts come from a `subscriptions/listen` subscription, a long-lived channel for notifications. Over STDIO, the client can send a `SubscriptionsListenRequest` at any time, and the server MUST acknowledge it with a `SubscriptionsAcknowledgedNotification`. Later notifications flow on the bidirectional STDIO channel, each tagged with the subscription's request ID.

If the connection terminates, as in a crash and restart, the client MUST re-send `SubscriptionsListenRequest` to re-establish its subscriptions. Oskar's fix is to remember which notifications each subscription requested and to send those listen requests again once the new server process is connected. The current MCP specification, not this historical proposal, is the authority on the protocol's requirements.